Gareth, a consultant, ships one integration to four clients who each reach Claude a different way. He wants a shared function that fetches a skill by ID and needs to know what changes from client to client.

The Get Skill operation is documented for four platforms, and each example has its own host and authentication. The Claude API at `api.anthropic.com` takes an API key as `Authorization: Bearer $ANTHROPIC_API_KEY`. Claude Platform on AWS uses AWS SigV4 request signing, through curl's `--aws-sigv4` option. Google Cloud (Anthropic managed) sends a Bearer access token from `gcloud auth application-default print-access-token`. Microsoft Foundry passes its key in an `api-key` header.

All four URLs end in `/v1/skills/$SKILL_ID`, and all four examples send `anthropic-version: 2026-10-21`. Gareth can share those parts and make the base URL and credentials per-client settings.